**Research preview MCP tunnels in claude.ai**

A research preview tunnel is an MCP tunnel in claude.ai whose page has any of three signs: it shows a **Beta** badge, it shows **Beta token**, or it has no **Connect tokens** section. If you already have a tunnel of this kind, read the guidance called Upgrading from research preview first, before you work with the supported Claude Enterprise releases of the tunnel stack.